Secret Detection, a security pattern in the advanced reference of plugin-dev's hook-development skill, is a Claude Code hook that inspects `.tool_input.content`. Its `grep -qE` expression matches a keyword (an API key variant, password, secret or token) followed closely by 20 or more alphanumeric characters. On a match the hook writes a denial to stderr and exits 2; otherwise it exits 0.

```bash
#!/bin/bash
input=$(cat)
content=$(echo "$input" | jq -r '.tool_input.content')

# Check for common secret patterns
if echo "$content" | grep -qE "(api[_-]?key|password|secret|token).{0,20}['\"]?[A-Za-z0-9]{20,}"; then
  echo '{"decision": "deny", "reason": "Potential secret detected in content"}' >&2
  exit 2
fi

exit 0
```